**The Prometheus paper card output with `max_tokens=300`**

`AnthropicMultiModal(max_tokens=300)` was the LlamaIndex configuration that the Claude Cookbook notebook "Multi-modal" (March 8, 2024, Python) used to describe `prometheus_paper_card.png`. The constructor call named no Claude model. The printed description identified the diagram's title and listed five parts (Contributions, Feedback Collection, Results, Insights and Technical Bits), then stopped mid-sentence at "The diagram uses".

```python
anthropic_mm_llm = AnthropicMultiModal(max_tokens=300)
response = anthropic_mm_llm.complete(
    prompt="Describe the images as an alternative text",
    image_documents=image_documents,
)
```